**My cost spreadsheet bills every Claude cache hit at 10% of input price. That's still right for all models, isn't it?**

No. The price of a prompt cache read (a hit, when a request retrieves content stored earlier) depends on the model, and ranges from 0.025x to 0.1x the base input price. Your spreadsheet needs a multiplier per model:

| Model | Cache read multiplier |
| --- | --- |
| Claude Fable 5.2, Mythos 5.2, Fable 5.1, Mythos 5.1 | 0.025x |
| Claude Opus 5.6, Opus 5.5, Sonnet 5.6, Sonnet 5.5 | 0.05x |
| All other models | 0.1x |

Your 10% figure is correct only for the last row, which includes Claude Opus 5 and Claude Sonnet 5. A read has the same duration as the cache write that preceded it.